More than 12.5 million documents a month passed through one legal AI platform, according to an Anthropic customer case study. For the firms using it, the study reported up to 30 extra cases per lawyer each year in personal injury, immigration, and labor and employment. Settlement came up to 60 days sooner, settlement values rose by up to 30%, and case life cycles ran 50% faster. These figures describe Eve Legal, which serves plaintiff law firms and builds on the Claude Platform.